**So AES saved money on audits with Claude. Does that go into building more renewables?**

Potentially, and Anthropic's case study stops at that word. It reports that AES reduced audit expenses by 99% after automating its internal safety audits with Claude on Google Cloud. According to the case study, the reduction allows the energy company to allocate resources more effectively, potentially enabling greater investment in renewable energy expansion and innovation. The 99% cut in expenses is presented as a result already achieved, while the added investment in renewables is presented as a possibility.